# How to lock down a Claude Agent SDK agent (TypeScript)

Listing tools in `allowedTools` doesn't restrict an agent by itself. Claude can call any session tool that is absent from both `allowedTools` and `disallowedTools`, and if that call needs approval, the permission mode handles it. A locked-down agent therefore needs a mode that refuses.

**Step 1. Pair the allow list with `dontAsk`.** This mode turns each prompt into a denial.

```typescript
const options = {
  allowedTools: ["Read", "Glob", "Grep"],
  permissionMode: "dontAsk" as const
};
```

Calls to `Read`, `Glob` and `Grep` are approved, except for reads from network paths and the actions no mode auto-approves. Each other call that would have prompted is denied, although a mod you installed (loaded through a plugin) can still approve some of those calls.

**Step 2. Account for calls that never prompt.** Anything that needs no approval in `default` mode runs here too, listed or not. That includes:

- read-only Bash commands
- tools like `Agent` that don't ask before running
- file reads inside your working directories

**Step 3. Hide built-in tools you don't want at all.** Put the bare tool name in `disallowedTools`. Its definition is then removed from the request, so Claude doesn't see the tool, rather than seeing it and having calls denied.

```typescript
const options = {
  allowedTools: ["Read", "Glob", "Grep"],
  disallowedTools: ["Bash"],
  permissionMode: "dontAsk" as const
};
```

With `Bash` gone from the request, the read-only shell commands from step 2 are no longer available to the agent.